**Two requests for one custom tool call**

Getting live order data into a Claude answer through the Messages API spans two requests. The first describes the lookup tool to Claude, and the response may include a call to it. The second request carries the lookup's result back. Each stage has its own name: the definition goes in the `tools` parameter, Claude's call appears as a `tool_use` block, and the returned data travels as a `tool_result` block.